How does a weekend demo become something that real customers depend on? A tech lead at an online ticketing company for community theaters faces that question. Her Claude-based feature works on her laptop, and launch is six weeks away. Short snippets no longer answer her questions, and she wants longer reading aimed at shipping.

Claude Platform publishes use case guides for this stage. They are in-depth production guides for building common use cases with Claude, so they suit a team whose goal is production and whose feature resembles something that many others build.

The entry point is the overview page at https://platform.claude.com/docs/en/about-claude/use-case-guides/overview. She starts there and checks whether one of the common use cases matches her feature. For replicable code samples to read alongside a guide, she can turn to the Claude Cookbook at https://platform.claude.com/cookbook.